**Q: I had months of conversations with Sonnet 4.6 on my Free plan. Now that the model's gone from the menu, were those chats wiped?**

Nothing was deleted. When Anthropic removed Claude Sonnet 4.6 from the model selector in Claude on December 8, 2026, for the Free, Pro, Max, and Ultra plans, the chats you had already made with it stayed in your account. What changed is the model that carries them forward: as you continue an old chat, it moves to Claude Sonnet 5.5 or to your default model. That switch doesn't happen automatically in every chat, so Anthropic recommends choosing Sonnet 5.5 in each one.